**Removing the advisor tool from `tools` to enforce a budget**

Removing the advisor tool (`advisor_20260301`, Claude Messages API beta) from `tools` is how an application enforces a conversation-level budget on the executor model's consults. Count advisor calls client-side and drop the tool once the count reaches your cap. Existing `advisor_tool_result` blocks can stay in the message history. One hazard remains: if you send earlier thinking blocks back, the removal can return a 400 error. Setting `prefix_mismatch_behavior` to `"drop_block"` avoids it.